To speed up the morning rush, an engineer at a car-rental chain has the staging environment send the long rental-policy prompt to the Claude API at 6 a.m. The hope is that production traffic will reuse what staging stored. Production shows no benefit.

The mechanism here is prompt caching, and the boundary it meets is the workspace, the unit that separates projects, environments or teams within a Claude Platform organization. Prompt caches are isolated by workspace on the Claude API and on some cloud platforms. On those platforms, a cache created by requests in the staging workspace isn't shared with requests in the production workspace, even though both belong to the same organization.

The early request has to run in the production workspace, for example with a Developer API key scoped to it. Because isolation by workspace covers only some cloud platforms, a team on a cloud platform should check its own platform's behavior.